**Late in a long multi-turn session on the Claude API, what actually happens when the conversation hits the context window limit?**

The limit cuts off that turn's output. Here is how a standard conversation gets there. The window begins empty, at 0 tokens. Turn 1 adds a user message and Claude's text response. Turn 2's input repeats both and adds the new user message, and turn 3's input carries everything from the first two turns plus another message.

Previous turns are preserved completely, so the total climbs with each exchange. The window must hold that history and the new output together, which is why the response is the part that gets cut once the limit is reached.